`adaptive` thinking is a requirement for the `"drop_block"` value of `prefix_mismatch_behavior` on the Claude API. That matters in a multi-model conversation with per-model `system` or `tools`, where `"drop_block"` normally covers a model running the preserved-thinking prefix check on another model's blocks. Without `adaptive` thinking, the alternative has two parts: move all the models to one shared `system` and `tools`, and delete all earlier thinking once.